**The `page` query parameter of List Agents**

`page` is an optional string parameter of List Agents (`GET /v1/agents`) in the Claude API's Managed Agents beta. It accepts an opaque pagination cursor taken from an earlier response, namely that response's `next_page` value. Sending the cursor retrieves the following page of agents. Paging ends when a response's `next_page` is null. Here `$NEXT_PAGE` holds the previous cursor:

```bash
curl -G https://api.anthropic.com/v1/agents \
    --data-urlencode "page=$NEXT_PAGE" \
    -H 'anthropic-version: 2026-10-21' \
    -H 'anthropic-beta: managed-agents-2026-04-01' \
    -H "Authorization: Bearer $ANTHROPIC_API_KEY"
```